The knowledge wiki quickstart in anthropics/claude-quickstarts demonstrates its pattern on M&A due diligence, and its example data includes an invented piece of analyst commentary. That document comments on Permira's offer for Squarespace in the form of a flash note attributed to "Example Capital Research", a fictional firm. Readers are told at the top that it was created for the demo and should not be taken as a real research note. The file sits at `managed-agents/knowledge-wiki/example_data/analyst_note_synthetic.md`.